A paralegal is handed a large stack of supplier agreements and asked how their terms relate to one another. Reading them in small batches loses the thread, because a clause in one agreement only matters when compared with a clause in another.

Document synthesis is the name Anthropic gave to this kind of work in its August 12, 2025 announcement of 1M token context for Claude Sonnet 4. Anthropic described processing extensive document sets such as legal contracts, research papers or technical specifications, and analyzing relationships across hundreds of documents while maintaining full context. The reason the longer window matters is that the documents can sit in the same request, up to 1 million tokens, so the comparison happens across the whole set rather than one batch at a time.